Release notes for a photo-editing app are drafted by Claude from merged changes. The product manager wants them brief, yet every user-visible change has to appear. The developer's first test simply fails any draft longer than ten lines, so a complete eleven-line draft and a rambling forty-line one get the same mark.

The manager's wish is a tradeoff between brevity and completeness, and the build-eval workflow for Claude-powered apps prefers a continuous measure over a hard pass/fail cutoff for such criteria. The developer could have the eval report each draft's length and the share of changes it covers as numbers. A threshold can always be applied to those numbers later, if the team settles on a limit. A binary grade allows no such second look, because it throws away the shape of the tradeoff: how much completeness each cut in length costs.